# Team convention: naming and renaming MCP servers for Claude Sonnet 5.6

**Scope.** This convention covers Messages API requests that reach external servers through the MCP connector on Claude Sonnet 5.6.

**Rule 1: choose safe names.** Keep names short and build them from ASCII letters, digits, hyphens and underscores, as in `example-mcp`. Such names work without changes. Claude Sonnet 5.6 returns a 400 error for a blank name, an overlong name, or one with an unsupported character. A host and port such as `localhost:8080` fails because of its colon.

**Rule 2: test anything unusual.** Send Claude Sonnet 5.6 a request that lists the server. If the name is refused, the error text gives the limits.

**Rule 3: rename in every place.** Change the name in both `mcp_servers` and `tools`. For a conversation in progress, also rewrite `server_name` in every `mcp_tool_use` block that gets sent back.

**Rule 4: treat a live rename as an edit.** Rewriting those blocks edits earlier turns, which Claude Sonnet 5.6 rejects by default. Send the `thinking-binding-controls-2026-08-01` beta header and this setting for the rest of the conversation:

```json
{
  "model": "claude-sonnet-5-6",
  "max_tokens": 16000,
  "thinking": {
    "type": "adaptive",
    "block_binding": { "prefix_mismatch_behavior": "drop_block" }
  },
  "messages": [{ "role": "user", "content": "..." }]
}
```

The API then drops the failing thinking blocks and reports them in the response's top-level `input_transformations` array. This is a stopgap, because dropped blocks can raise output tokens.

**Rule 5: apply the same caution to tool schemas.** Modifying a tool's schema in a running conversation also counts as an edit on Claude Sonnet 5.6. That includes cleanup work such as removing keywords that aren't part of JSON Schema.